Effective realized rates are per-token prices worked out from an organization's own Claude API reports. They serve as a fallback when Anthropic's Pricing page cannot be consulted. The calculation needs two reads from the Usage and Cost Analytics API:

```
GET /v1/organizations/analytics/cost
GET /v1/organizations/analytics/usage
```

The first returns amounts in cents and the second returns token counts. Dividing each amount by its matching token count gives the rate, provided both reads cover the same range. An organization needs a credential for this API; individual accounts have none.